Anthropic's Enterprise AI Transformation Guide for Retail gives three reasons that a demand forecasting pilot builds operational confidence. AI augments existing forecasting processes rather than replacing them, its recommendations can be validated against historical performance, and implementation can start with a single category or region. The guide claims that organizations reduce stockouts, capturing lost sales, and reduce excess inventory, which means fewer markdowns, while improving forecast accuracy. It adds that category managers shift from manual number-crunching to strategic assortment decisions and that higher full-price sell-through yields better margins.